The overview for a food-delivery backend has been approved, but Wei, the engineer who has to build it, finds that boxes and arrows leave his questions open. He doesn't know what an order record holds or what happens when a restaurant's system fails to respond.

Such questions belong to Deep Dive, the third step in the framework of the system-design skill in Anthropic's Engineering plugin. The step covers five topics: data model design, API endpoint design, caching strategy, queue/event design, and error handling and retry logic. For endpoint design, the skill names REST, GraphQL and gRPC.

Wei can map his doubts onto that list. The order record is a data model question, the unresponsive restaurant falls under error handling and retry logic, frequently read menus raise caching strategy, and notifying couriers of new orders is a matter of queue/event design.